`discover_zapier_actions` is Zapier's own app and action discovery tool, and it is the primary way the build-connector skill in Anthropic's Small Business plugin checks Zapier for a product. The skill has Claude locate the tool by calling `ToolSearch`, then run it with the exact product name. This path depends on the Zapier MCP being present, which is normally the case because the plugin declares it in `.mcp.json`.